**Q: Fetching a Claude API environment: does the ID go in a query string like `?id=`, or in a JSON body?**

Neither. On the Claude API's beta Get Environment endpoint, the ID is a path parameter, so it is a segment of the URL itself: `GET /v1/environments/{environment_id}`. The parameter is called `environment_id`, its type is string, and it is the only path parameter the endpoint takes.

In a shell script you can keep the string in a variable and append it to the path:

```bash
curl https://api.anthropic.com/v1/environments/$ENVIRONMENT_ID \
    -H 'anthropic-version: 2026-10-21' \
    -H 'anthropic-beta: managed-agents-2026-04-01' \
    -H "Authorization: Bearer $ANTHROPIC_API_KEY"
```

Here `$ENVIRONMENT_ID` holds a value such as `env_011CZkZ9X2dpNyB7HsEFoRfW`.